# Worked example: the patch step of ci-review

Suppose the Claude Security plugin's GitHub Action has run its ci-review skill on a pull request, and the report holds three findings. F1 and F3 lack the marker `older_than_the_change`; F2 carries it.

Two gates come first. The probe file `.git/claude-security-probe.json` must set `suggest_patches` to `true`, and no finding's weakness ids, in `cwe_id` or `other_cwe_ids`, may include CWE-798, CWE-259, CWE-321 or CWE-671. Had F2 held CWE-798, the review would show no finding's text and no fix, and the step that explains findings would be skipped as well. Here neither gate blocks. The suggest-patches recipe also needs at least one surviving finding without `older_than_the_change`, and F1 meets that.

The selection passed to the recipe is normally `all`. If the probe's `change_scan_effort` is `high`, `all` would also take older flaws, so the skill names the ids instead:

```
F1,F3
```

The repository root comes from `git rev-parse --show-toplevel`, and the patch base is the full commit id that the scan stamped, `revision.commit`. An unclean working tree does not stop the step.

Claude then dispatches patch-generator and patch-verifier agents and tells each one its limits, in the revision round too. A verifier may try the project's documented test command once. If that command is refused, the verifier does not retry it in a different spelling or tool, nor reach for `python3 -c`, `pip` or a hand-written harness. It reports what could not run and judges the patch by reading. Claude keeps its turn open through all of these agents, since an unattended session that ends its turn is never woken.